# How to retrieve a Claude API service account with curl

These steps fetch one service account, a named non-human identity in your organization, through the Claude API's Get Service Account endpoint.

**1. Obtain the right credential.** The endpoint needs an OAuth access token with the `org:admin` scope and rejects Admin API keys. There are two ways to get such a token. One is to log in with this command:

```bash
ant auth login --scope org:admin
```

The other is a workload identity federation (WIF) rule.

**2. Set the ID.** The URL has a single path parameter, `service_account_id`, a string that holds the ID of the account you want. Put that ID in the shell variable `SERVICE_ACCOUNT_ID`.

**3. Send the request.**

```bash
curl https://api.anthropic.com/v1/organizations/service_accounts/$SERVICE_ACCOUNT_ID \
    -H 'anthropic-version: 2026-10-21' \
    -H "Authorization: Bearer $ANTHROPIC_API_KEY"
```

The variable name `ANTHROPIC_API_KEY` can mislead. Whatever it is called, the value sent after `Bearer` has to be the `org:admin` OAuth access token from step 1. Placing an Admin API key in that variable will not authenticate the call.

**4. Know which header is optional.** The `anthropic-version` header takes a string and may be omitted on this endpoint. The command above includes it with the value `2026-10-21`.

A successful call answers with status 200 and a JSON description of the service account.